Two agents at an electronics startup have the same complaint, which is too much text in context. One tracks a board design through a long review, collecting check results at each step. The other pauses once to sift distributor listings for a replacement capacitor, then carries on.

On the Claude API, the origin of the bulk picks the lever. The review agent's results pile up across a long loop, which points to context editing or compaction. Each edit breaks the prompt cache from that point, and neither helps if the cleared content is still needed.

The sourcing agent has one self-contained step with bulky intermediates. That step fits a subagent, a separate worker that does the sifting and can optionally run on a cheaper model. If the deciding model needs to see those listings to judge well, the subagent is the wrong choice.